**Prompt review: a competitive teardown request for Claude Cowork**

A product manager drafted this prompt for Claude Cowork and asked for comments:

```
Compare us to the market. Use our website for our features.
```

**Comment 1: "the market" is a category.** Name two or three competitor products instead, for example Acme and Northwind. Named products keep the research targeted and the comparison matrix readable. A whole market turns into a survey that nobody finishes.

**Comment 2: no research scope.** List what Claude should browse: "product, docs, changelog, pricing page, and recent reviews." That list makes the teardown cover what the competitors ship, what they charge and what customers actually say.

**Comment 3: the website is the wrong basis for your own column.** A website carries what marketing says. Point Claude at internal material with a phrase such as "our docs and Figma," so your column in the matrix reflects what the team has built and designed.

**Comment 4: nothing asks what still needs a response.** Add "everything they shipped last quarter that we haven't answered." With that phrase, the competitors' changelogs feed a backlog conversation, kept apart from the evergreen positioning.

**Comment 5: two additions improve the draft.** If the team has an earlier teardown it likes, drop it into the working folder (the folder Claude reads from), and Claude matches its structure and voice. Also append "flag anything you're not confident about," so the reviewer knows where to look first.